The customer-inquiry-intake skill in Anthropic's Claude for Manufacturing plugin scores its bid/no-bid recommendation against three things: capability, the check against plant constraints, and actual cost on comparable closed work orders. It uses actual cost rather than standard cost because actual cost is the number that says whether the last job of this kind made money. Each comparable is cited as of the date its work order closed, together with how old it is, since a comparable from two years ago was priced in a different material market.